`history-import-status.json` is a status file that Claude Desktop 4.16336.0 and later write for each user and update during the migration from a cloud provider to Claude Enterprise. Its `schemaVersion` is `1`. A device-management script can read it to check whether a computer has finished migrating. The file sits in the user's Claude data folder, meaning the `Claude` folder that Claude Enterprise uses and not the `Claude-3p` folder. A script that runs as SYSTEM or root must read each user's own folder.